**Q: I've been told that the Claude Messages API is covered by our BAA, so I assume every feature I can use with it is covered too. Correct?**

Only the first half is correct. The Messages API is an Eligible Service under Anthropic's Business Associate Agreement (BAA), but coverage of its features follows a fixed list. On a HIPAA-ready API organization, the covered Messages API features are:

- Prompt caching
- Structured outputs
- Memory
- Web search
- The bash tool
- The text editor tool

These six are covered under versions of the BAA accepted after 4/1/26. Any Messages API feature that doesn't appear on this list is not covered under your BAA, so compare each feature that your application uses against it.